**Can I forward an incoming stream straight to Claude's Files API?**

*My Java web handler receives documents as an `InputStream`. Every example I've seen uses `Paths.get(...)`, so I assumed disk is mandatory.*

Disk isn't required. In the Claude Java SDK, the `.file(...)` method on `FileUploadParams.builder()` accepts three kinds of input: a path from `java.nio.file.Paths.get(...)`, an `InputStream`, or a `byte[]`. Hand your stream to it directly:

```java
// incoming is your InputStream
FileMetadata meta = client.files().upload(
    FileUploadParams.builder()
        .file(incoming)
        .build());
```

If your handler has already read the content into memory, pass the `byte[]` instead. The call returns a `FileMetadata`, and `meta.id()` is the ID you use to reference the file in a message. The Claude Files API is out of beta; `client.files()` works without a beta header on SDK 2.56.0 or later.